# Handover note before I change companies

Hi Mei,

Friday is my last day, and three pieces of our Claude Platform automation need your attention.

**The deploy job uses my key.** It is a personal key, one of the two key types that the Claude Console added on August 27, 2026. A personal key acts as its owner, with the owner's permissions, and stops working when that person leaves the organization. Please replace it with a service account key. That type acts as a service account, carries that account's permissions, and stops working when the service account is archived, so nobody should archive it during cleanup. Our old workspace API key is still supported, though as a legacy option.

**Agents live in the repository.** We moved to `ant apply`, which arrived in version 1.30.0 of the `ant` CLI on September 3, 2026. It can create and update agents, environments, skills, memory stores, and deployments. To change one, edit the file that describes it, run `ant apply`, and approve the plan that it prints. The command writes a lockfile named `claude-lock.json`. Keep it committed, because it is what makes CI and your machine update the existing resources and not create new ones.

**The reporting scripts need one header.** I have not finished auditing them. On September 1, 2026, the guides for the Claude Enterprise Analytics API, the Compliance API, and the Admin API's Claude Enterprise user management and spend limits endpoints started showing `anthropic-version`. It belongs on every request to those endpoints, just as elsewhere in the Claude API. The spend limits script already sends it, and the analytics script is still to check.

Thanks,
Daniel